`sandbox.filesystem.denyRead` is a Claude Code setting that stops sandboxed commands from reading the paths you list. Its typical use is a credential file that the sandbox's default read policy would otherwise leave exposed. It is meant for files that commands shouldn't read. When a credential file has to be protected and also stay usable through the sandbox proxy, the setting to use is `sandbox.credentials`.